Tomás, a new hire on a university research computing team, has been asked to document an existing Claude Managed Agents agent and wants to know what Terraform can report about it. The `anthropic_beta_agent` data source in the Anthropic Terraform provider (public beta) returns fourteen read-only attributes: `archived_at`, `created_at`, `description`, `execution_identity`, `id`, `mcp_servers`, `metadata`, `model`, `multiagent`, `name`, `skills`, `system`, `tools` and `updated_at`. Of these, `metadata` is a Map of String, while `mcp_servers`, `skills` and `tools` are attribute lists.

```hcl
data "anthropic_beta_agent" "lab" {
  agent_id = var.agent_id
}

output "agent_name" {
  value = data.anthropic_beta_agent.lab.name
}
```

All fourteen are read-only, so Tomás can refer to them in his configuration but cannot set them in the data block.